Self-managed GitLab instances have extra network requirements when a Claude Team or Enterprise organization syncs a plugin marketplace from them (GitLab support is in beta). The instance's hostname must resolve to a public IP address, and the instance must accept HTTPS connections from Anthropic's outbound IP addresses. Webhook deliveries for automatic sync travel from the instance to `api.anthropic.com`, so outbound HTTPS requests to that host must be possible. If a private certificate authority issued the TLS certificate, the CA certificate in PEM format is also needed.